Nobody is watching an overnight Claude Managed Agents (beta) run, and a tool call stops to ask for approval. The right answer is `deny`; approving every paused call with `allow` is wrong in any run. Such pauses can occur under the `auto` permission policy. An agent created in Python with `name="MCP Agent"` and `model="claude-opus-5-6"` sets that policy in the `tools` list below, which pairs `agent_toolset_20260401` (web tools off) with an `mcp_toolset` for an MCP (Model Context Protocol) server.

```python
tools = [
    {
        "type": "agent_toolset_20260401",
        "default_config": {"enabled": True, "permission_policy": {"type": "auto"}},
        "configs": [
            {"name": "web_fetch", "enabled": False},
            {"name": "web_search", "enabled": False},
        ],
    },
    {"type": "mcp_toolset", "mcp_server_name": "my-tools"},
]
```